**Q: Fastest way to get a Sign in with Claude login working for staff only, no waiting on approval?**

Limit the OAuth app's audience to your organization. In the Claude Console, open the app's **Settings** tab, find **Who can link**, pick your organization, and save. The status switches to **Active** without a review by Anthropic.

That **Active** label covers a small audience. Only members of the Claude Console organization can sign in, and everyone else is shut out. If you might want outside users someday, plan for it now, because opening the app later can block members from signing in until Anthropic approves it. Sign in with Claude is a beta service, so this behavior can change.